# Audit checklist: sorting a Claude Code setup by who decides

Most controls in Claude Code exist in two forms. In the non-deterministic form, Claude (the model) decides. In the deterministic form, you configure the control and the result does not depend on Claude's judgment. Go through five areas and note which form your project relies on in each.

**Actions.** Your prompt, the `CLAUDE.md` instruction file and skills that Claude picks up itself leave the choice to Claude. Hooks, along with the setting of which skills only you can start, are configured.

**Reach.** Auto mode, which runs commands without individual approval, uses a classifier that counts as non-deterministic. Deny rules and managed settings are the deterministic counterparts.

**Completion.** Asking for evidence, `/goal` and `/code-review` are non-deterministic ways to establish that work is done. Tests, a typecheck, a `Stop` hook and CI are deterministic.

**Spending.** The effort level and Claude's own pace are not fixed limits. `--max-turns` or `--max-budget-usd` with `-p` are deterministic, and so is a spend limit you have set.

**Final say.** Claude's summary of its own work is non-deterministic. Branch protection is deterministic, as is a person approving the merge.

After sorting, look for entries on the wrong side. Two signs identify them:

- A `CLAUDE.md` line that has collected more and more emphasis and that Claude still misses should become a hook.
- A hook that enforces only a preference should be deleted, leaving that choice to Claude.